`accumulate()` adds message building to a stream in the Anthropic Rust SDK (beta). On its own, `client.messages().create_stream(params)` returns the Claude API's events as they arrive. With `accumulate()` chained on, the SDK also assembles the full message, and `final_message()` returns it. The position in the chain matters: `accumulate()` is called before `.await`.

```rust
let mut stream = client.messages().create_stream(params).accumulate().await?;
while let Some(event) = stream.try_next().await? {
    if let Some(text) = event.text_delta() {
        print!("{text}");
    }
}
let message = stream.final_message().await?;
```